Joaquín wanted fresh ideas, so he told Claude everything about his microscopy setup, plus his hunch about the bottleneck. The results stuck closely to that hunch.

Too much context can bias Claude, because Claude gives weight to every detail included, so results can get too narrow. The Claude Academy course AI Fluency for Scientists (beta) illustrates this with an overloaded prompt:

```
I'm a third-year postdoc in an academic lab and my work focuses on why ER-positive breast tumors stop responding to tamoxifen, using 12 patient-derived organoid lines imaged every 6 hours on a spinning-disk confocal and segmented in CellProfiler, which is slow, so I think deep-learning segmentation is where AI would help most.
```

It lists line counts, imaging intervals, the instrument, the software and the writer's own guess. Joaquín should trim his prompt toward the question, the model system and the method.